**What comes back after updating a service account in the Claude API**

A successful update of a service account (a named non-human identity in an organization) answers with status 200 and the account itself. In the example response, `id` is `svac_01SDCCSbTxrXDpWc1phhtcfK` and `type` is `"service_account"`. Alongside them are `name`, `description` and `organization_role`, and three pairs of fields: `created_at` with `created_by_actor_id`, `updated_at` with `updated_by_actor_id`, and `archived_at` with `archived_by_actor_id`. The Claude API's beta Update Service Account endpoint calls this return type `BetaServiceAccount`.